Academic standards from all 50 states, along with the progressions beneath them, are available to Claude through a connector that every teacher on Claude for Teachers has included. The K-12 teacher skills in anthropics/k12-teacher-skills were written to use it effectively, and the README tells anyone whose environment lacks access to these tools to adapt the skills. The connector is the Learning Commons Knowledge Graph Claude connector.